Three questions appear when a hookify example rule matches a `console.log` statement being added: "Is this for debugging or should it be proper logging?", "Will this ship to production?" and "Should this use a logging library instead?" They sit under the heading "Console.log detected". Hookify takes this message from the markdown body of the rule file, the text that comes after the YAML frontmatter. The rule is `warn-console-log`, one of the examples in the hookify plugin in the GitHub repository anthropics/claude-plugins-official.